Every guidebook that Priya, an architecture student, opens for Lisbon gives her forty attractions of equal weight. She cares about a few building styles, good local food and only exceptional museums. Claude approaches an itinerary differently. It searches the web for current recommendations, then filters that research through the criteria she gave, picking out the architecture styles, food experiences and museums that matter to her instead of producing a comprehensive attraction list. The result is a day-by-day plan with realistic timing, actual walking distances and backup options, in an editable format she can update as plans change.

She states her criteria in the prompt, for example Manueline architecture and skipping generic collections. She also makes sure web search is enabled, unless she has the new Claude experience, which has no toggle and searches when it helps.